Before approving a Claude Desktop update, an endpoint manager searches the configuration keys for a switch that controls whether staff can pick up terminal conversations stored on SSH servers. He finds none.

The capability is `/resume` for Claude Code sessions saved on a Linux or macOS SSH host, on Amazon Bedrock, and it has no configuration key of its own. Users get it when Claude Desktop updates (it requires 6.28899.6 or later), wherever its conditions hold:

- `inferenceProvider` is `bedrock` or `mantle`, with requests going straight to Amazon Bedrock.
- `sshHostProgramsPreinstalled` is unset or `false`.
- The Claude Code engine has a credential on the host.
- The host's managed settings, if any, hold the session to Amazon Bedrock.
- The whole session ran on Amazon Bedrock.

Sessions also can't be listed or selected on a host that `sshHostAllowlist` doesn't allow.